Priya runs product for a language-learning app and has been asked to build one screen her team can check each morning. She has the numbers but no idea what goes where.

The metrics-review skill in Anthropic's product-management plugin (GitHub repository anthropics/knowledge-work-plugins) recommends five tiers. The top row holds the North Star metric, the measure at the head of the metrics hierarchy, with its trend line and target. The second row is a scorecard of L1 metrics, the health indicators such as acquisition, activation, engagement, retention, revenue and satisfaction. Key funnels or conversion metrics fill the third row, and recent experiments and launches fill the fourth. The bottom, or drill-down, carries L2 diagnostic metrics, segment breakdowns and detailed time series for investigation. This order follows the skill's principle that the most important metric should be the most visually prominent.